**Aren't "threat" and "vulnerability" the same thing? Why would a bug-hunting agent need a threat model at all?**

The Claude Cookbook vulnerability detection agent (April 2026, Claude Agent SDK) treats them as different. A threat, such as "attacker achieves memory corruption via untrusted file parsing", still stands after a patch. A vulnerability, such as a line that doesn't bounds-check `len`, is gone once patched. The threat model asks what could go wrong with the system, who would do it and which outcomes matter, independently of any particular bug. In the pipeline, the find loop is the step that hunts vulnerabilities. The threat model serves two later steps: it tells the find loop where to hunt, and it tells triage how to score the findings.